**Q: New to this. When I created a Managed Agents webhook endpoint, the Console showed a string starting with `whsec_`. Is that important, or can I come back for it later?**

Store it right away. That string is the endpoint's signing secret, the key your handler needs in order to verify the HMAC signature on each notification that Anthropic sends. It is prefixed with `whsec_`, it is 32 bytes, and it is shown only once, at the moment the endpoint is created. You can't count on viewing it again later.

Put the value in the `ANTHROPIC_WEBHOOK_SIGNING_KEY` environment variable, where the SDK's `client.beta.webhooks.unwrap()` reads it during verification. The Console's **Manage -> Webhooks** page also supports rotating the secret.